Teams running Claude through Microsoft Foundry, Amazon Bedrock (including bedrock-runtime), Claude Platform on AWS, either variant of Claude Models on Google Cloud (Anthropic managed or Google managed) or the Claude API itself share one beta mechanism for handing a refused request to another model. The refusal may include a token under `stop_details.fallback_credit_token`, which the retry on the fallback model then redeems. This mechanism is called fallback credit, and its beta header is `fallback-credit-2026-07-01`.